Results for the orchestrator pattern, where a frontier Claude model plans and cheaper workers do the bulk work, depended on the workload in Anthropic's measurements. On work larger than any context window, it cost about half as much as the frontier model solo and earned a lower score. On routine search work it acted as tail insurance: about half the average cost, and less still at the expensive tail, meaning the costliest tasks. That advantage reversed on the harder full set. The figures are directional and need validation on a project's own eval.